**Automating IOC investigation for SIEM and SOAR tools**

A security team that wants indicators of compromise (IOCs) investigated autonomously can build an agent to do it. Several threat intel sources get queried, the results are cross-referenced and mapped to MITRE ATT&CK, and structured reports come out for integration with SIEM and SOAR systems. The Claude Cookbook shows this build in an April 2026 recipe named "Threat intelligence enrichment agent".